`NewEnrollmentURL` is the Go SDK's name for the method that creates a Verification Portal enrollment link for a user profile on Claude Platform on AWS. Other languages spell it differently, and all place it in the beta namespace:

```
Go:    client.Beta.UserProfiles.NewEnrollmentURL()
C#:    client.Beta.UserProfiles.CreateEnrollmentUrl()
Java:  client.beta().userProfiles().createEnrollmentUrl()
PHP:   $client->beta->userProfiles->createEnrollmentURL()
Rust:  client.beta().user_profiles().create_enrollment_url()
```

Each corresponds to `POST /v1/user_profiles/{id}/enrollment_url`, the beta call AWS uses in place of `action_urls`. It takes no body and goes with the `anthropic-beta: user-profiles-2026-08-18` header.